A payroll analyst opens a workbook, asks Claude a question in the Excel sidebar, and finds that it will not work with the file. He is puzzled, because as far as he knows nobody marked this workbook with one of the classifications that his company has ruled out.

His company is on an Enterprise plan and has turned on blocking of Microsoft Purview sensitivity labels in Claude. With that blocking on, Claude for Excel, the Excel add-in, stays away from a workbook in two cases. The first is a workbook that has a blocked label. The second is a workbook whose label Claude cannot read. An unreadable label therefore produces the same result as a blocked one, and it may explain what the analyst sees even if his file has no blocked label.